Two exports of the same Slack channel, taken a week apart by a biotech lab's inventory script, disagree. The first shows nothing for how Claude participates, and the second shows `{"type": "mention_only"}`. Nobody on the tooling team wrote that value.

A researcher had picked the @-mention option in Slack before the channel was set up. In Claude Tag, a mode that a person chose in Slack and that isn't stored still applies. Meanwhile the Claude Tag API (beta, available to Claude Enterprise organizations only) returns `null` for the channel's `reply_mode`, and a later read can return the person's mode in place of `null`.

So Claude was following the researcher's choice at the time of the first export too. The script should accept that `reply_mode` can go from `null` to a mode with no API write, and it shouldn't read `null` as proof of `automatic`.